To put a participant's own video on the page after joining a Zoom Video SDK session, the Next.js sample in the partner-built Zoom plugin for Claude (Anthropic's knowledge-work-plugins repository) uses both the client and its media stream. Video begins with `await stream.startVideo()`. The participant's ID comes from `client.getCurrentUserInfo()`. An element showing the video is produced by `stream.attachVideo(currentUser.userId, VideoQuality.Video_360P)` and added to a div through `containerRef.current?.appendChild(element)`. The component wraps this sequence in a function called `startVideo`, run by its "Start Video" button.